**Q: I've had so much vague feedback over the years, the "this feels off" kind. What rules does the design-critique skill in Anthropic's Design plugin give Claude to avoid that?**

The skill sets five principles for giving feedback. The first is to be specific: say "The CTA competes with the navigation" rather than "the layout is confusing" (CTA meaning call to action). The second is to explain why, by connecting feedback to design principles or user needs. The third is to suggest alternatives, proposing solutions rather than only identifying problems. The fourth is to acknowledge what works, because the skill holds that good feedback includes positive observations. The fifth is to match the stage, since early exploration gets different feedback than final polish.